**Delete chat** is the endpoint in Anthropic's Compliance API that permanently deletes a chat. The deletion also covers all messages and files associated with that chat. The path takes the chat's ID as `claude_chat_id`:

```http
DELETE /v1/compliance/apps/chats/{claude_chat_id}
```

This is a destructive operation, and it cannot be undone once it has run.